Users who belonged to no RBAC group (team) on a given UTC day are collected in one unassigned row with a null ID when the legacy Claude Enterprise usage report is grouped by team. Named teams appear with a tagged ID like `rbac_group_012rppKaSVsmTo6NqRDXQXNF`, which matches the ID in the activity resources and can be sent back unchanged in the `rbac_group_ids[]` filter. The field holding it is `rbac_group_id`, filled by `group_by[]=rbac_group_id` on the Claude API's `GET /v1/organizations/analytics/usage_report`, an endpoint that requires a `read:analytics` key.